**Long conversations in Claude Code 2.1.301 and 2.1.302**

A conversation in Claude Code, Anthropic's agentic coding tool, can grow too long for something that has to read it. Compaction is the step that condenses a conversation into a summary. Versions 2.1.301 and 2.1.302 each changed when the conversation is condensed or how the user controls it.

The first case is a model switch. Moving to a model with a smaller context window can leave a conversation too long for the new model. Version 2.1.301 improved this switch by having the previous model summarize the conversation first.

The second case involves auto mode, a permission mode in which a classifier performs a safety check on tool calls. The classifier can be client-side or server-side. With the server-side classifier, a conversation too long for the safety check used to result in every checked tool call being denied. Version 2.1.302 changed the outcome so that the conversation is compacted instead. That release also introduced the environment variable `CLAUDE_CODE_AUTO_MODE_MODEL`, which applies to the other arrangement: it selects the model for the client-side classifier and leaves the model for server-side auto mode unchanged.

The third case is idle compaction. Version 2.1.302 added a row named `Idle compaction` to `/config`, where the user can switch the behavior off or back on. The notices that Claude Code shows after an idle compaction were also rewritten in that release, and they now say how to turn it off.